# The StockPilot reorder-policy skill: what it is and what it reads

StockPilot is the example inventory-management agent for an outdoor-gear retailer used in Workshop W5 of Code with Claude 2026. Its reorder rules live in a skill file at `agent-decomposition/.claude/skills/reorder-policy/SKILL.md` in Anthropic's `anthropics/cwc-workshops` GitHub repository. These workshop materials are not maintained and are not accepting contributions. The skill answers two questions about a SKU (stock-keeping unit, one product item): whether to reorder it, and how many units to order.

The file opens with YAML frontmatter holding two fields:

```yaml
---
name: reorder-policy
description: How to decide whether and how much to reorder a SKU. Load this whenever a task involves reorder recommendations, purchase orders, or "should we restock" questions.
---
```

The `description` does two jobs. Its first sentence states what the skill covers, and its second states when the skill should be loaded.

Three inputs come from CSV files. The value `on_hand` is taken from the SKU's latest row in `/mnt/user/data/stock_levels.csv` and is summed across warehouses unless the task concerns a specific warehouse. The value `reorder_point` is in `/mnt/user/data/products.csv`. For `avg_daily_sales`, Claude is told to take the mean of `units_sold` over the last 14 days in `/mnt/user/data/sales_history.csv`.

The remaining inputs depend on other skills. The `lead_time_days` value belongs to the chosen supplier, for which the policy points to the supplier-selection skill. The forecasting skill supplies `forecast_qty`, `confidence` and `flags`, but only if the task looks forward more than 14 days or mentions a promo or season. When an escalation has to be written, the policy hands that to the notify-templates skill.